**`gcloud auth application-default login` and Claude on Vertex AI**

The command `gcloud auth application-default login` authenticates you with GCP (Google Cloud Platform). It is the step to run before accessing Claude models on Vertex AI:

```
gcloud auth application-default login
```

This instruction appears in an evaluation answer in the Claude Cookbook guide "Retrieval augmented generation" (July 2, 2024), where the generated answer and the reference answer both named this command and the judge, Claude 3.5 Sonnet, marked the generated answer correct.